A developer at a construction software company wants a reminder tool that emails whoever vouched for a security control. The Compliance API's Security posture results endpoint, `GET /v1/compliance/organizations/{organization_id}/security_posture`, gives him a value starting with `user_` and no name or address.

The `attested_by` object on an attestation (a person's saved statement about a control) identifies that person by `user_id` alone, next to a `type` that is always `user_actor`. The List organization users endpoint supplies the name and email address of each current member, so the tool can match the ID against that list. Someone who is no longer a member falls outside what the list covers. The same ID also appears as the `user_id` of the `actor` on the attestation activity, which links the result to its recorded event. `attested_by` is filled only for keys with `read:org_audit`, or with both `read:compliance_user_data` and `read:compliance_org_data`.